The Verification Portal (portal.anthropic.com) is where end customers apply for zero data retention (ZDR) on Covered Models when Anthropic has told a Claude Platform vendor that its customers apply to Anthropic directly. "End customers" means the vendor's own customers. Each one submits an application of its own, starting from an enrollment link that the vendor sends. Anthropic reviews every application, and a review can take several weeks.